A print shop's job-quoting assistant lost its connection's whole state folder, and nobody had a current backup. The developer needs a checklist for the night.

Rebuilding `data/` for a Claude Enterprise MCP tunnel on Docker Compose takes five steps, in this order:

1. Create the directory.

   ```bash
   sudo install -d -m 0700 -o 65532 -g 65532 data
   ```
2. Store the connect token again, and don't start the stack yet.
3. Put the certificates back, using the case that fits the host and its certificate option.
4. Create both containers again once setup passes or the copy is done. Skip this if the procedure for switching to a certificate authority (CA) that setup added has already done it.
5. If the connect token is new, have an Owner revoke the old one.

The shop had to store a new connect token, so step 5 applies.